If listing webhook endpoints works but updating one of them returns a `404`, compare the ID in the path with the IDs your organization has. This Python example prints them for Claude API organization webhooks (beta), using an Admin API key from `ANTHROPIC_API_KEY`:

```python
client = anthropic.Anthropic()

for endpoint in client.beta.organization.webhooks.list():
    print(f"{endpoint.id}: {endpoint.url} ({endpoint.state})")
```

A request gets a `404` whenever its `webhook_endpoint_id` doesn't match an endpoint in your organization.